**Q: Does Claude Opus 5.6 get a heads-up before context editing wipes tool results?**

It doesn't. Context editing is a beta feature that clears tool results from a conversation. Claude 5.5 and earlier models receive a warning before the clearing happens, but Claude Opus 5.6 receives none. An agent that depended on that warning may not save what it needs.

After migrating, test whether your agent stores important results in time, for example by writing them with the memory tool. If it doesn't, find the tools that return those results and list them in the `exclude_tools` option of context editing. Requests can keep succeeding while this goes wrong, so check the agent's behavior and not only the response status.